**Risk register: getting access to Enterprise Frontier Safeguards**

This register covers an organization on Claude Models on Google Cloud (Anthropic managed) that is about to accept the terms for Enterprise Frontier Safeguards (EFS, beta). Acceptance changes more than the workspaces chosen for EFS.

**R1. Setup starts without a plan.** Some setup choices can't be undone. *Mitigation:* Before starting, decide which workspaces will use EFS, choose the cloud account and region for the Google Cloud Storage bucket, and name a cloud admin, an Organization Admin and the reviewers of Safety Cases.

**R2. Activity recording is assumed to be switchable.** The Compliance API turns on and begins recording activity when the terms are accepted. A Claude Console organization with EFS can't turn it off itself. *Mitigation:* Brief the organization's owners ahead of acceptance.

**R3. Access Transparency is treated as a trial.** This feature records Anthropic personnel access to the data it covers. It turns on one workspace at a time, for example when EFS is turned on there, and it has no way back to off. *Mitigation:* Approve the workspace list before any change is made.

**R4. Copies appear outside the EFS workspaces.** After access is granted, workspaces configured to retain data may keep copies of API requests and responses, in Anthropic-managed storage or in the company's own bucket. Later changes to workspace or organization settings don't remove copies already kept. *Mitigation:* List which workspaces retain data before accepting.

**R5. The team expects to read every copy.** A copy is readable only if **Safety Case and Transcript storage** is connected or Anthropic flags that copy for review. *Mitigation:* Decide during planning whether to connect that storage.